Summarizing material, searching for information, writing creatively or with a collaborator, answering questions and coding are all conversational and text processing tasks that one AI assistant can take on. Some of this help automates a job, and some of it augments the person doing the job. The assistant from Anthropic that covers this range, in work and in the rest of life, is Claude, which is built to act as a thinking partner and to go well beyond what a simple chatbot offers.